The Slop Test of the outreach-composer skill in Anthropic's small-business plugin sets word ceilings for outreach messages and says what to do when a draft exceeds one: "cut rather than tighten." The parts that go first are the opener, the credentials paragraph and the closing summary. The file's reason is that none of those three parts earn their space in the message.